A finance analyst who codes on the side has a question from a colleague and a passage retrieved from a company report. So far she has glued the two together as one run of text, and she wants a clearer layout before sending them to Claude.

Claude Academy's "Building with the Claude API" course gives an example final prompt for retrieval-augmented generation (RAG), the technique of supplying retrieved text as context. It opens with an instruction, puts the question inside `<user_question>` tags, and puts the retrieved chunk inside `<report>` tags:

```
Answer the user's question about the financial document.

<user_question>
How many bugs did engineers fix this year?
</user_question>

<report>
## Section 2: Software Engineering
This division dedicated significant effort to studying various infection vectors in our distributed systems
</report>
```

She can keep this structure as a template and fill in her colleague's question and her own retrieved passage.